**A fallback branch that can never run**

If a framework guarantees that a value is present, a fallback for its absence is dead code. A reply from an external API is different, and so is anything a user supplies: those cross a system boundary and deserve validation. To have Claude Opus 4.5 or Claude Opus 4.6 draw that line when they overengineer, tell them to skip error handling, fallbacks and validation for cases that can't occur, to rely on internal code and framework guarantees, and to validate only at boundaries. Anthropic's anti-overengineering sample prompt files this under Defensive coding.